**Bug review: the thread that was rebuilt on every turn**

Consider a Python agent that sends the `thread` field itself on the Claude Messages API, using the message threads beta (`message-threads-2026-08-12`). A thread lets a *continue* request carry only new messages. When a continue fails, the agent *replays* by sending the full conversation with `thread={"type": "create"}`. A review of its error handling finds three defects.

**Endless replays.** For one conversation, each continue returned `thread_not_found`, the replay succeeded, and the next continue failed again, costing two requests per turn. The agent stored only its history and the last response id. It needs two more values: `replayed`, true when the last reply came from a replay, and `threaded`, false once the conversation can't use a thread. A `thread_not_found` directly after a replay should end threading for that conversation.

**A missing branch.** `thread_unsupported_request` was never handled. Whether a create or a continue request returns it, that turn and all later ones should go out as ordinary full-conversation requests with no `thread` field.

**A fragile lookup.** The handler indexed `e.body["error"]["details"]["error_code"]` directly, which breaks when the body isn't a dict or a key is missing.

The corrected handler takes the `anthropic.APIStatusError` raised by the continue call:

```python
def still_threaded(e: anthropic.APIStatusError, replayed: bool) -> bool:
    body = e.body if isinstance(e.body, dict) else {}
    code = ((body.get("error") or {}).get("details") or {}).get("error_code")
    if code == "thread_unsupported_request" or (code == "thread_not_found" and replayed):
        return False  # send without thread from now on
    if code not in ("thread_not_found", "thread_already_continued", "thread_continue_in_flight"):
        raise e
    return True  # replay in a new thread
```

The agent assigns the result to `threaded`. It sets `replayed` to `True` after a create request that followed an earlier response id, and back to `False` after a successful continue.